Workshops at Lena's training company rarely stay in one big group. Facilitators split people up, sketch ideas together, and hear from attendees who would like to hide a messy room or take part by phone. Her freelance developer builds in Flutter, and Lena asks whether Zoom's Video SDK has anything in these areas before she approves the estimate.

The developer checks the Flutter module map in the Zoom plugin for Claude, which is partner-built and published in the `anthropics/knowledge-work-plugins` GitHub repository. According to that map, the Zoom Video SDK for Flutter includes subsession, whiteboard, virtual background and phone/CRC helpers. They form the last entry under the heading "Media and session helpers", after the recording, live stream and live transcription helpers.

Each of Lena's four wishes has a helper to investigate. The module map only names these helpers and doesn't describe their methods, so the developer treats it as an index.